**What happens at each sigma level in bands.yaml?**

Anthropic's AI-native SDLC playbook (August 2026) defines three response tiers for its "closing the loop" play in version-controlled config, where σ is a standard deviation from a metric's rolling baseline. At 1σ the detection script only logs. At 2σ it invokes Claude read-only to diagnose. At 3σ Claude may act, though only by opening a PR into the review gate or triggering a pre-approved runbook. The playbook's example bands.yaml monitors the CI test failure rate:

```yaml
metric: ci_test_failure_rate
baseline: rolling_30d
rules: western_electric
tiers:
  1sigma: { action: log }
  2sigma: { action: diagnose,
            tools: "Read,Grep,Bash(gh run view *)" }
  3sigma: { action: propose,
            routes: [pull_request, runbook:rollback-deploy] }
```